Lena decodes a token from her company's identity provider and finds an internal application identifier in `aud`, the JWT audience claim, where she expected her MCP server's URL. No setting changes it. A teammate suggests reusing the application registration from another MCP server to save setup time.

Some authorization servers always use their own identifier as the token audience, and MCP authorization allows for that. Lena's server should compare the audience with that identifier. In the Protected Resource Metadata document, which tells clients which authorization servers her server trusts, the `resource` value stays her server's own URL, such as `https://your-server.com/mcp`.

The teammate's shortcut is ruled out. An MCP server must reject tokens that weren't issued for it, so the identifier must belong to this MCP server only. Lena doesn't share one application registration between servers and creates a separate one for hers.